Seametric Mobile Analytics, a plugin in the Claude marketplace, lets Claude answer questions about mobile apps and games across several services. For Firebase/GA4, the questions can concern users and revenue. AdMob is covered for ad earnings, RevenueCat for subscriptions, and Google Play for crash rates. The listing describes the plugin as read-only.